**Can the code execution tool go into requests that I submit in bulk, or is it limited to ordinary one-at-a-time calls?**

Bulk submission works. The Messages Batches API on Claude Platform accepts the code execution tool, which lets Claude run Bash commands and work with files in a sandboxed container. Tool calls made inside a batch are priced exactly as they are in regular Messages API requests. In practice, that means no charge beyond tokens when the request includes `web_search_20260209` or `web_fetch_20260209` (or later). Without those tools, you are billed by execution time with a 5-minute minimum, 1,550 free hours per organization each month, and $0.05 USD per hour, per container, afterward.